The Orshot connector is set up in three steps that, according to Orshot's listing, take a minute. The user first connects it, then authorizes with their Orshot account, and finally asks Claude to list their templates or render a first image. The listing notes that the account comes with 100 free credits every month and that no credit card is needed.